When Claude Code downloads settings outside Claude Desktop, Anthropic may keep a record of the download. Such a record includes the Claude account ID of the user, the time, and the version of Claude Code. Recording takes place for an organization that is managed from the Enterprise Admin Console for Claude Desktop's third-party (3P) mode (Organization settings on claude.ai), during the time that the organization has usage analytics turned on.